**Actions that trigger Access Transparency**

*Before I touch our workspace settings, I'd like a list of what flips Access Transparency on, since I hear it's permanent. We carry EFS customer traffic.*

Access Transparency is the Compliance API record of access to your data by Anthropic personnel. In the organization carrying your Enterprise Frontier Safeguards (EFS) customers' traffic, any of these turns it on permanently for a workspace, new or existing: turning on EFS, turning off Anthropic Human Review, attaching a bucket, or attaching a customer-managed key. Merely registering a bucket has no such effect. Note that Anthropic can refuse to attach a bucket or a customer-managed key while Human Review is on. The same triggers apply on Claude Platform, Claude Platform on AWS, and Claude Models on Google Cloud (Anthropic managed).